**`leaveSession`, `cleanup` and `DestroyZoomVideoSDKObj`**

`leaveSession(bool endSession)` leaves the current session in the Zoom Video SDK for Linux, and the host can use it to end the session for all participants. In the Zoom plugin's example it is called with `false` and opens a three-step teardown. The next step, `cleanup()`, releases SDK resources, and `DestroyZoomVideoSDKObj()` finishes the sequence.

```cpp
video_sdk_obj->leaveSession(false);
video_sdk_obj->cleanup();
DestroyZoomVideoSDKObj();
```